`ANTHROPIC_API_KEY` is the environment variable that holds the API key for cURL calls to the Claude API. Set it in the shell before making requests:

```bash
export ANTHROPIC_API_KEY="your-api-key"
```

Each cURL command then passes its value in the `x-api-key` header, written as the option `-H "x-api-key: $ANTHROPIC_API_KEY"`. The shell substitutes the stored key for `$ANTHROPIC_API_KEY` when the command runs.